An MCP tool that modifies its environment but only ever adds to it needs an explicit annotation to say so, since the default value of `true` describes it as possibly destructive. Under Model Context Protocol specification 2026-07-28, the additive-only description is `destructiveHint: false` in the tool's `ToolAnnotations`. The distinction matters solely for tools whose `readOnlyHint` is `false`, and clients receive it as a hint that may not match real behavior.

```json
"annotations": {
  "readOnlyHint": false,
  "destructiveHint": false
}
```